A developer on a small product team has conventions that matter only for the API folder. She doesn't want them loaded while she edits the marketing pages.

In Claude Code, she can put them in a subdirectory CLAUDE.md, a markdown instruction file placed in a folder below the one where the session was started. It loads on demand: `app/api/CLAUDE.md` loads when Claude reads a file under `app/api`, not at session start. Anthropic's June 18, 2026 article on steering Claude Code rates its context cost as low, since it consumes context only while that subdirectory is being worked on.

One behavior is worth knowing for long sessions. After Claude Code compacts the conversation, the file's contents are lost until that subdirectory is touched again. Path-scoped rules, which load only for matching files, behave the same way.